`CLAUDE_CODE_SUBAGENT_MODEL` changed its role in Claude Code 2.1.251. Before that version it overrode everything; from 2.1.251 it sets the default subagent model. Two more specific choices take precedence over it: the `model:` value in an agent definition, and a model given explicitly when a subagent is spawned (a per-spawn model).